Bringing your own encryption key to Enterprise Frontier Safeguards (beta) on Claude Models on Google Cloud (Anthropic managed) depends on the organization having customer-managed keys enabled. Two other requirements hold regardless of the key choice. The organization needs to have been given access to Enterprise Frontier Safeguards, and the person doing the setup needs a role on the relevant Google Cloud project, namely `roles/claude.admin`.